`travel-day` is the RailCore plugin's skill for helping a passenger on the day they travel on an Indian Railways train. It works from the passenger's PNR and uses RailCore. The skill is meant for use in Claude when someone says that they are travelling today or tomorrow, or asks where their train is.